**Q: We run headless sessions with `--sdk-url`. In the past a dead remote connection ended the process with exit code 0, so our scripts treated it as success. Do we still have to work around that?**

Not on version 0.3.142 or later of the Claude Agent SDK for TypeScript. That release made headless `--sdk-url` sessions exit with a non-zero code and print a diagnostic to stderr when the remote transport closes permanently. A permanent close means a 401, 403 or 404 response, or a permanent WebSocket close.

Before 0.3.142, those sessions silently exited 0, which is the behavior you remember. Your scripts can now detect these failures from the exit code and read stderr for the diagnostic.